**Is the Profound plugin relevant to your work? A decision guide**

The questions below match a marketing team's needs against what the Claude marketplace listing for the Profound plugin says the plugin offers.

**Do you have data in Profound?** The plugin is built around a user's own Profound data. Its listing promises to let you "Access all of your Profound data: visibility, citations, and AI bot traffic directly from Claude." If your team works with Profound's visibility figures, citation records or AI bot visit data and wants to reach them from Claude, this is the purpose the plugin states for itself.

**Do you want to automate something with that data?** According to the listing, the Profound plugin can be used to build automated reports, alerts and other workflows that power marketing data. A team that wants an automated report drawing on its Profound citation data, or an alert tied to AI bot traffic, is asking for the kind of workflow the listing describes.

**Which tools come with it?** Two tools appear on the Profound listing: `search_docs` and `execute`. Only their names are given there, so the listing alone does not explain how each one works.

**Where is it found?** Profound's page in the Claude marketplace is claude.com/marketplace/plugins/profound, under the tagline "Pull Profound Visibility, Citation, & AI Bot Visit Data." The page includes an "Add to Claude" link that opens in a new tab.